"It works in my demo, but what will I get wrong once real parents are calling?" That question comes from Hannah, a junior engineer building a phone and text line for a chain of swimming schools. She has never shipped a communications application, and she wants guidance on how such things are built for live use and which mistakes to steer around.

Her application uses SignalWire, and the SignalWire plugin in the Claude marketplace addresses both halves of her question. According to its listing, the plugin comes "with production patterns and the traps to avoid." Those accompany its help with building SignalWire voice, messaging, video, and AI agent applications. The short description makes this claim without naming the individual patterns or traps. Hannah can read it at claude.com/marketplace/plugins/signalwire.